**I'm new to this. Our team spends a lot of time going through prior authorization requests. Is there anything in Anthropic's healthcare plugin for that?**

Look at the `prior-auth` skill in Claude for Healthcare, found at `skills/prior-auth` in the plugin. It reviews prior authorization requests with clinical documentation synthesis, meaning it draws the clinical documentation together as part of the review. The plugin's README lists it for both payers and providers. Because the plugin is experimental and not validated for clinical use, its output should not drive coverage or patient-care decisions without qualified human review, and the plugin is meant for evaluation against test or sandbox systems.